**Q: Who is Todd Lohr, and why did Anthropic interview him?**

Todd Lohr is KPMG US Vice Chair and Head of Client Technology & Innovation. His focus is bringing AI to KPMG's clients through products and platforms, and he has worked on the firm's AI capabilities for more than a decade. Anthropic interviewed him for a Claude "Perspectives" article dated November 23, 2026, titled "KPMG's Todd Lohr on AI when your data is also your clients' data." The conversation covers adopting frontier AI and building safeguards at the same time, and what that means for a firm that holds its clients' most sensitive data.